Anthropic's context lifecycle measurement, which compared context editing, compaction and the prune on a triage job, priced its runs from the usage fields in the responses. It applied Claude Sonnet 5's list prices, with cache writes at $2.50 USD and cache reads at $0.20 USD per million tokens. Each reported cost is the mean of three runs. These cache prices are specific to Claude Sonnet 5, and the price of a cache read differs by model.